**Q: Something went wrong with an order Claude Duet placed for me. Who do I complain to?**

It depends on what went wrong with the purchase, which Claude Duet (a research preview) pays for through Link or Shop Pay.

- For order status, delivery, a return, or a product refund, contact the store that sold the item.
- For a Link charge or trouble with your Link account, select "Get help" in the Link app or visit Link support.
- For a Shop Pay charge or trouble with your Shop Pay account, contact Shop support.
- If Claude Duet picked a different product, store, or option than the one you meant, contact Claude support.